**Q: Okay, I'm confused. I signed up for Max 20x, and now everything about Claude Code talks about "Max" and "Ultra". Which one am I, and is Ultra some new tier with extra features?**

You're on Ultra, which is the new name for the Max 20x plan. The plan formerly called Max 5x is now named Max. If you want to confirm which one you have, look at your subscription on claude.ai.

In Claude Code, Max and Ultra have the same features, so nothing in the feature list is exclusive to Ultra over Max. Both include `/big-bets`, for example, and neither includes Code Review. For usage limits and pricing, see the Claude pricing page at https://claude.com/pricing.